**Q: Spreadsheet output from cash-flow-snapshot: what sheets, what filename?**

The workbook has three sheets, named Summary, Detail and Risks, and the file is saved under this pattern:

```
cash-flow-snapshot-[YYYY-MM-DD].xlsx
```

The cash-flow-snapshot skill in Anthropic's small-business plugin always produces this XLSX workbook, and it tells Claude to read `xlsx/SKILL.md` first, before building the sheets. Summary holds the 30/60/90-day forecast table with its confidence bands. Detail lists all transactions grouped by forecast window. Risks lists the flagged risks, each with its dollar impact and the window that it affects.